After a three-hour planning meeting, engineering manager Sofia returns to eight pieces of work she handed Claude that morning. She doesn't want to open each one to learn where it stands.

If she sent the work through Claude Code Projects, the Overview pane gives her that status. Projects are in public beta on Pro, Max, Ultra, Team, and Enterprise plans; a project is one conversation in which Claude starts a thread, a separate working session, for each task.

The Overview pane shows which threads finished, which pull requests are ready for review, and which thread is waiting for her answer. Threads that need her are listed under **Waiting on you**. Sofia can answer those first and then move on to the pull requests that are ready.